**`mcp__ccd_pr` and `mcp__ccd_host`**

In Claude Desktop on 3P, these names cover the pull request tools and the tools that act on the Mac, for example showing a file in Finder. Neither group passes through a corporate launcher, the program an organization uses to start Claude Code, because Claude Desktop runs them itself, outside the launcher's macOS sandbox. Listing `mcp__ccd_pr` and `mcp__ccd_host` in `disabledBuiltinTools` turns them off.